Prompt engineering has two advantages over fine-tuning, according to the evaluation log of the Claude Cookbook guide "Retrieval augmented generation", published July 2, 2024. First, it preserves the model's general knowledge, while fine-tuning carries a risk of catastrophic forgetting. Second, it is more effective than fine-tuning at helping the model understand and use external content, such as documents retrieved from a knowledge base.